**`.claude-button-dark`: four new values for the same variables**

`.claude-button-dark` is a short rule that reassigns the color variables of the Claude button, the control for sign-in or Linked billing in Claude Platform OAuth (beta):

```css
.claude-button-dark {
  --claude-button-fill: #141413;
  --claude-button-fill-hover: #262624;
  --claude-button-text: #FAF9F5;
  --claude-button-border: #73726C;
}
```

The fill variable is the background, the fill-hover variable is the background on hover, and the other two color the words and the border. The class is added beside `claude-button` on the element, so both names appear in the `class` attribute.